**Q: 18 tools and counting. Anything to try before going multi-agent?**

Yes, the Tool Search Tool. Anthropic's January 23, 2026 article "Building multi-agent systems: When and how to use them" says that an agent with 15-20+ tools spends significant context and attention understanding its options, and it advises considering the Tool Search Tool before adopting a multi-agent architecture.

The Tool Search Tool lets Claude discover tools dynamically, on demand, so that all the tool definitions do not have to be loaded upfront. Anthropic says this can reduce token usage by up to 85% while improving tool selection accuracy. The 85% figure is an upper bound.